**Q: In the Sentry triage quickstart the browser consent went through and the credential saved without complaint. So my org accepts the token?**

Not necessarily. In Anthropic's Sentry triage quickstart (claude-quickstarts, `managed-agents/sentry`), the OAuth consent completes and the `mcp_oauth` vault credential saves either way, even for an SSO-enforced or policy-restricted organization that will reject the token on every call. A successful save therefore tells you nothing about acceptance.

For this reason `oauth_setup.py` runs a probe called `mcp-oauth-validate` right after it creates the credential. The probe catches the problem when it can, which is not a guarantee. For an SSO org, the quickstart advises assuming that rejection is possible until a manual run proves otherwise.